The Claude Security plugin's configuration interaction audit classifies each runtime option by its read site, the place where code reads the option's internal variable, and never by its name. An option is security-relevant if that variable can influence an enforcement point (a code location where a security check executes) in one of three ways: appearing in a guard on the enforcement path, gating initialization that the enforcement depends on, or feeding data that the enforcement consumes. The audit notes that options named debug, compat, legacy, performance or test frequently pass this test. Claude records the rationale for each option, along with the exclusions.